**Q: I'm new to this. Apart from cost and waiting, is there any downside to giving Claude Fable 5 more effort? What do I actually get from it?**

The benefits are real. Effort is the control that trades intelligence against latency and cost, and at higher levels Claude Fable 5 often checks its own work very well, reasons in a sophisticated way, and delivers its most rigorous output.

The downside appears on routine jobs. Given a simple task at higher effort, Claude Fable 5 may collect more context and deliberate longer than the task calls for. For routine work, choose `medium` or `low`. If you stay at a higher level for its rigor, you can add a prompt instruction that rules out unrequested tidying or refactoring.